`ZOOM_HOST_USER_ID` is the environment variable that identifies the meeting host in the Node.js example of the Zoom plugin's guide "Automatic Skill Chaining: REST API + Webhooks" (anthropics/knowledge-work-plugins). The guide marks it as required for S2S (server-to-server) meeting creation and warns not to rely on `me`. If it is unset, the example's `/api/meetings` route responds with status 500:

```js
const hostUserId = process.env.ZOOM_HOST_USER_ID;
if (!hostUserId) {
  return res.status(500).json({ error: 'missing_host_user_id', detail: 'Set ZOOM_HOST_USER_ID for S2S meeting creation' });
}
```